`--agent` names the subagent that serves as a Claude Code background session's main agent, and the choice survives a resume or restart. Claude Code restores the agent along with its tool restrictions. It looks in the session's own directory first, provided you have trusted that workspace, so a project-scoped agent still loads when you resume from a different directory. Should the agent no longer exist, the session continues with the default tools, and its transcript opens with a warning that names the agent. Agent view, which lists background sessions, is in research preview.